Headers such as `Authorization` and `Host` fall among the four kinds that Claude Code 2.1.251 put behind an approval step: credential, org/tenant, routing, and API-behavior headers. The step applies when managed settings or project settings are the origin of the value. The setting that carries these headers, and that the release changed, is `ANTHROPIC_CUSTOM_HEADERS`.